Missing information about a portfolio company is meant to be requested from the user. Unknown covenant levels prompt a request for the terms of the credit agreement, an absent budget or plan prompts a request for that document, and sector-specific KPIs are chosen by asking which ones matter for the company instead of assuming them. Claude receives these instructions from portfolio-monitoring, a skill in the anthropics/financial-services repository.